Cancel is the operation that ends an unfinished dream in Claude Managed Agents, where dreams are research-preview jobs that reorganize an agent's memory store. Its result depends on the dream's current `status`. From `pending` or `running`, the dream moves to `canceled` immediately. On a dream that is already `canceled`, the call is an idempotent no-op. On a `completed` or `failed` dream, the call returns 400. In the Python SDK it takes the dream's ID:

```python
client.beta.dreams.cancel(dream.id)
```